**Q: If Gmail fails during a business-pulse run in Anthropic's Small Business plugin, I assume the error gets printed at the top of the report so I can't miss it. Right?**

No. The business-pulse skill deliberately keeps that error out of the body of the pulse, which is its name for the report it produces. Gmail authentication can be flaky, so the skill has a fallback for it. When the Gmail call errors, Claude is instructed to skip the Watch List (the email-based part of the pulse) silently and add "Gmail unavailable" to the appendix. To find out whether mail was checked on a given run, look in the appendix rather than the main text.